Routing a summarized conversation to a fallback model, or sending it with a revised tool list, does not get the summary rejected on the Claude API, as long as the receiving model supports the `compact-2026-09-04` beta. What may be lost is the reasoning in the turns left unsummarized, because its verification depends on stricter rules about the model, `system` and `tools`. The object that moves this freely is the signed `compaction` block produced by on-demand compaction.